Is it cheaper to squeeze a conversation early? The builder of a family-history research agent assumed so and set it to condense its context into a summary after every few record lookups. Now the agent, which runs on Claude Fable 5.1, works from recaps in place of the census entries it read.

The assumption deserves a check against the price of cache reads, meaning input served from the prompt cache. On Claude Fable 5.1 they cost $0.25 USD per million tokens, 2.5 percent of that model's input price. At that rate, rereading 200,000 cached tokens costs $0.05. Cache read pricing differs by model, so the figure applies to Claude Fable 5.1 specifically.

Compacting early to save cost can therefore be the wrong trade-off between cost and intelligence. The builder should experiment with later compaction points.